An outcome in Claude Managed Agents is a target result set for a session. It comes with a rubric, and a separate grader applies that rubric to check the agent's work. The checking continues until the target is met. The grader is distinct from the agent whose work it evaluates.